**Q: I figured launch-your-agent would pick a Sonnet-class model by default to keep costs down. Is that how it chooses?**

No, the default is the newest Opus-class model. Anthropic's launch-your-agent skill puts quality first, and its reasoning is that runs still cost cents. It drops to a Sonnet-class model only if the founder explicitly wants cheaper or faster runs. The `speed: fast` setting is narrower still, since the skill uses it only if the founder asks about latency. This model and budget posture is captured in question 8 of the founder interview for a Claude Managed Agent, and the actual model pick happens at launch.